**Identifying the parent channel behind a Claude Tag setting**

For a Claude Tag setting such as `enabled` or `environment_id`, one possible origin is a parent channel, and the Anthropic Terraform provider (public beta) identifies that parent with a String beginning `slch_`. The attribute is read-only and is named `slack_channel_id`, the same name used at the `slack_channel` level, although in this position it refers to the parent. On the `anthropic_beta_claude_tag_slack_channel` resource, the enclosing object is `slack_parent_channel`, as in:

```text
sources.environment_id.slack_parent_channel.slack_channel_id
```